Priya builds a desktop research assistant that asks a remote tool server to search a large archive. Her users sometimes realize mid-search that they typed the wrong query, and her app simply hides the spinner while the server keeps grinding away.

Her app is a Model Context Protocol (MCP) client, the side that issues requests to an MCP server. The MCP specification, version 2026-07-28, supports optional cancellation of in-progress requests through notification messages. A client SHOULD send a cancellation notification to indicate that a request it previously issued should be terminated. How the signal travels depends on the transport. Over stdio, Priya's client MUST send `notifications/cancelled` referencing the request ID. Over Streamable HTTP, closing the SSE response stream is the signal, and no notification is required or expected.